When a channel is the settings level behind a Claude Tag guest policy, or behind part of the `instructions` text, the Anthropic Terraform provider identifies that channel with a value beginning `slch_`. The value is a read-only string, and it is the only field at that level. In the `anthropic_beta_claude_tag_slack_workspaces` data source it is called `slack_channel_id`, and it sits inside the `slack_channel` attribute under `items.sources.guest_policy` and under `items.sources.instructions`.